**Finding a plugin's marketplace in usage data**

A value such as `serena@claude-plugins-official` names a plugin together with its marketplace, which tells an admin more than the bare plugin name does. This information is not always available, so the value comes back as null whenever it is unknown. The field that carries it is `qualified_plugin_name`, part of each row in the response of Get Plugin Usage (`GET /v1/organizations/analytics/plugins`), a beta organization analytics endpoint of the Claude API.